To prevent accidental broadcasts, one Pushwoosh plugin in the Claude marketplace deliberately leaves out the ability to send live messages, according to its listing. The same listing states, "Every action runs under your own Pushwoosh permissions." Both statements describe Pushwoosh ManyMoney, which connects an AI client to a user's Pushwoosh project for natural-language work on messaging.